A wedding stationery designer wants Claude to run a routine on an invitation file and keep it for the next couple. He is curious which tools in the connection deal with routines like this and which deal with rendering.

The Affinity MCP server, Claude's link to the Affinity by Canva desktop app, has four script tools: `execute_script`, `list_library_scripts`, `read_library_script` and `save_script_to_library`. They sit alongside a capability in its Claude marketplace listing, which is saving favourite workflows as reusable scripts in Affinity's Scripting panel.

The server's two rendering tools are `render_spread` and `render_selection`. These six are part of a set of eleven tools, and none is usable unless both Claude desktop and Affinity are running, since the server is only active then.